**What goes in the opening request when I want Claude to use a tool?**

*First time using tools with the Claude Messages API. Which top-level fields do I send?*

The opening request has two jobs: define the tool and ask the question. This example does both with four top-level fields, `model`, `max_tokens`, `tools` and `messages`:

```json
{
  "model": "claude-opus-5-6",
  "max_tokens": 4096,
  "tools": [
    {
      "name": "get_weather",
      "description": "Get the weather forecast for a city.",
      "input_schema": {
        "type": "object",
        "properties": { "city": { "type": "string" } },
        "required": ["city"]
      }
    }
  ],
  "messages": [{ "role": "user", "content": "What should I pack for Lands End today?" }]
}
```

The tool definition sits in the `tools` array, and the question travels as a `user` message inside `messages`. The model ID and the value 4096 are the choices made for this example.